**Zoom S2S and User OAuth token requests compared**

The OAuth runbook in the partner-built Zoom plugin for Claude supplies validation commands for two Zoom OAuth flows, S2S (server-to-server) and User OAuth.

| | S2S | User OAuth |
|---|---|---|
| Use case | Backend automation on your own account | Acting on behalf of users |
| Grant type | `account_credentials` | `authorization_code` |
| Other body fields | `account_id` | `code`, `redirect_uri` |

Most of the request is the same in both. Each is a POST to `https://zoom.us/oauth/token`. Each carries an `Authorization: Basic` header whose value is the client ID and client secret, joined by a colon and base64-encoded, and each declares `Content-Type: application/x-www-form-urlencoded`.

```bash
curl -X POST "https://zoom.us/oauth/token" \
  -H "Authorization: Basic $(printf '%s:%s' "$ZOOM_CLIENT_ID" "$ZOOM_CLIENT_SECRET" | base64)" \
  -H "Content-Type: application/x-www-form-urlencoded" \
  -d "grant_type=account_credentials&account_id=$ZOOM_ACCOUNT_ID"
```

That command is the S2S request. The user auth-code exchange differs in its body, so the last line becomes:

```bash
  -d "grant_type=authorization_code&code=$ZOOM_AUTH_CODE&redirect_uri=$ZOOM_REDIRECT_URI"
```

An S2S request therefore names an account through `$ZOOM_ACCOUNT_ID`, while the user exchange submits an auth code along with the redirect URI.

Two more flows appear in the runbook's list without a sample command. The device flow serves browserless devices, and client credentials serve chatbot-only scenarios. The runbook puts the choice among all four at the top of its checklist and warns that the wrong flow causes scope and token errors later.